**What happens when a tool needs sign-in mid-chat**

A customer who hasn't signed in asks Claude about an order from an online store, and a **Connect** button appears in the Claude app chat. The customer signs in to the store, and Claude repeats its call to the order-listing tool with an OAuth access token attached. The button appeared because the first call carried no access token and the store's MCP server rejected it with a `401` error. This sequence is lazy authentication, which works only with OAuth and leaves safe tools, such as product search, usable without sign-in.